**Q: I've got the 25 required charts done for my initiation report and want it to look fuller. What extras does the initiating-coverage skill suggest?**

Task 4 (Chart Generation) of the initiating-coverage skill, part of the equity-research plugin in the anthropics/financial-services repository, lists ten optional charts for added visual density and storytelling:

- chart_19: Customer Acquisition Trends
- chart_20: Unit Economics Evolution
- chart_21: Product Roadmap Timeline
- chart_22: Geographic Expansion Map
- chart_23: R&D Investment Trends
- chart_24: Sales & Marketing Efficiency
- chart_25: Working Capital Trends
- chart_26: Debt Maturity Schedule
- chart_27: Ownership Structure
- chart_35: Analyst Price Target Distribution

Nine of them occupy the consecutive numbers 19 through 27, and the tenth is chart_35. You can add none, some or all of them, for a total of 25 to 35 charts.